The head of an application security team is tired of watching her analysts open alerts that turn out to be nothing, and she wants numbers before trusting a tool to dismiss any of them. Anthropic's case study on Semgrep, a cybersecurity company using Claude in Amazon Bedrock, reports three figures for that job. With Claude, Semgrep confidently labels 20% of security findings as safe to ignore. Those labels have a 92% user agree rate and a 96% security researcher agree rate, so agreement was measured separately for the people using the product and for security researchers. On scale, the case study says Semgrep processes and analyzes thousands of security findings for customers daily. The only Claude version the case study names is Claude 3.7 Sonnet.